**Is a separate code path needed for custom Agent Skills?**

*We already call Anthropic's PowerPoint Skill through the Claude Messages API. I've been budgeting time for a second integration to handle the Skills we upload ourselves, since I figure they run differently.*

You can drop that second integration. Anthropic Skills and custom Skills share one integration shape and one execution environment: each needs the code execution tool, and each is declared with the same `container` structure. What separates them is their origin and their management. Anthropic builds and maintains its own Skills, while you upload and manage custom ones through the Skills API. Only the values in the entry change:

```python
{"type": "anthropic", "skill_id": "pptx"}
{"type": "custom", "skill_id": "skill_01AbCdEfGhIjKlMnOpQrStUv"}
```